Anthropic tells the operator of a recipe and menu-planning platform to end one customer's no-retention arrangement. The developer writing the runbook isn't sure what ending it involves and considers switching the account off.

On Claude Platform, stopping zero data retention (ZDR) for an end customer has a defined meaning: move that customer's requests for models under the platform's ZDR terms to 30-day retention.

The same step applies when the scheduled check of `programs.efs.status` finds any of these:

- `rejected`
- `pending` after it was `active`
- `active`, with the `data_retention_exemption` feature `inactive` for more than a few minutes

What happens to the eligibility mark, which ZDR shares with Enterprise Frontier Safeguards (EFS), depends on the status. The platform removes it for `rejected` and keeps it in the `active` case. The runbook also needs the direct-instruction trigger, because the status doesn't show every refusal.